**Q: After I shrink an image for Claude, can I throw away the big version? My zoom tool could just crop from the smaller file.**

Keep both. The zoom-tool pattern in the Claude Cookbook (Python) gives each copy its own job. The full-resolution original is what the tool crops from. The pre-resized copy, produced by the notebook's `prepare_image()` helper, is what Claude actually sees, so its size defines the coordinate space for the `x1`, `y1`, `x2`, `y2` values in a zoom request.

```python
originals = images
views = [prepare_image(image) for image in originals]
```

The `zoom` function is defined after these lines and closes over both lists. It passes the original and the view's size to `handle_zoom()`, the helper that maps the coordinates onto the original and crops:

```python
return handle_zoom(originals[image_index], views[image_index].size, x1, y1, x2, y2)
```